# A conversation about a short revocation list

Two engineers were looking at a request to the Claude Platform OAuth revocation endpoint (beta), `https://auth.claude.com/v1/oauth/revoke`, which ends connections between their app and customers' Claude organizations.

**Dana:** We sent `user_profile_id` for a profile with three connections and got `503`. The retry came back 200, but `revoked_connection_ids` held only one ID. Did two survive?

**Ravi:** Probably not. A `503` means the request didn't finish, and nothing gets undone. Whatever the first call ended stays ended. The retry completes what remains and reports only that, omitting the connections that the first call had already ended.

**Dana:** Our retry resent the identical body. Is that right?

**Ravi:** Almost. Keep the same parameters, back off first, and get a new client assertion, the JWT from our identity provider.

**Dana:** Could the retry wait in the weekly cleanup batch?

**Ravi:** Not for `user_profile_id`. That form should be retried within a day. Past that, the retry still ends connections that are active, but it skips the leftovers of the ones that the failed call ended, their OAuth tokens for instance. Clearing those takes one request per stored `connection_id`. Requests by `connection_id` have no deadline and can be retried whenever we like.

**Dana:** What about the `429` and `500` we logged last month?

**Ravi:** Both get backoff too. On this endpoint, `429` says that too many failed requests came from our IP address. A `500` says `auth.claude.com` failed to process the request. If the `500` keeps coming back, we contact Anthropic support or our account team.